A newly hired developer at a marine equipment manufacturer is told to help run the company's parts-lookup agents on its own infrastructure. He opens the documentation for self-hosted Claude Managed Agents and sees a note about access. A friend at another company, which has never used the product, asks him how to get started.

The two need different routes. The manufacturer's Claude Console organization already has access. If the developer belongs to that organization, he signs in to the Claude Console at https://platform.claude.com, switches to that organization, and reloads the documentation page.

His friend's company has no access yet. Access to self-hosted Claude Managed Agents is requested by contacting the Anthropic account team, so the friend's first step is a message to the account team for her company.